# Troubleshooting questions after moving to Claude Code 2.1.285

Some deliberate changes in version 2.1.285 of Claude Code, Anthropic's coding tool, can look like faults at first. Each question below is paired with the change behind it.

### Why did my MCP server named `widgets` stop loading?

That server name was reserved in cloud sessions and on self-hosted runners. A user's own server called `widgets` does not load there, and neither does one with a close spelling such as `widgets_`. The fix is to rename it.

### Why can't I turn on Auto-memory in `/memory`?

Check how the session was started. Auto-memory can't be turned on from a background session, or from a session that was started by one of Claude Code's own tools. Switching it off from those sessions continues to work.

### Why did a review run although `disableWorkflows` is on?

Pull request reviews from Code Review, and `/ultrareview`, were changed to run with `disableWorkflows` on. The setting still blocks them in one case, which is when the administrator of the machine running the review set it there, using MDM or the managed-settings file.

### Why is my session using a 1M context window when my gateway stops at 200K?

Sessions behind a custom `ANTHROPIC_BASE_URL` were changed to use the 1M window on models that have one: Opus 4.7+, Sonnet 5+ and Fable. Anyone whose gateway stops at 200K is told to run `/autocompact 200k`.